`invalid_storage_arn` and `sandbox_egress_restricted` are the two error codes listed for the Claude API's beta Update External Storage endpoint, which renames an External Storage bucket or clears its name. The first comes with HTTP status 400 and the second with HTTP status 403. Each appears as the value of `error.details.error_code` in the response body. The endpoint can also return the API's general HTTP errors.